The on-call engineer for a dog-walking marketplace got woken at 3 a.m. because a proof request for a minutes-old Access Transparency event returned `404`. By the time he looked, the same request succeeded. He wants the pager to fire only for something real.

In the transparency log (beta), an inclusion proof shows that an event is covered by a checkpoint, the signed statement committing to all entries so far. `GET /v1/compliance/transparency_log/inclusion?leaf_index={index}` returns `404` when the latest published checkpoint does not cover that position. For an index read off a served event, this is transient, so retry after a short delay.

The anomaly worth escalating is narrower: the event has a `transparency_log_leaf_index`, yet its inclusion proof still cannot be fetched long after a covering checkpoint should have been published. His job should record when each index was first seen, retry quietly, and page only on long-standing failures.